**Silly question maybe: can Claude critique the few-shot examples that I plan to give to Claude?**

It can. Once you have an initial set, you can ask Claude to evaluate it for relevance (how closely the examples mirror your actual use case) and diversity (whether they cover edge cases and vary enough). You can also ask for additional examples based on the set. One prompt can do both:

```xml
<examples>
  <example>{{EXAMPLE_1}}</example>
  <example>{{EXAMPLE_2}}</example>
</examples>

These examples are for a prompt that writes recipe summaries. Evaluate them for relevance and diversity, then generate two more based on them.
```

A final set of 3–5 examples gives the best results with current models such as Claude 4.6 and later and Claude Haiku 4.5.